A department head tends to fire off one-line requests, and her shared folders hold several versions of the same file. She worries that an AI assistant would pick one silently and build on the wrong numbers.

Several illustrative demos on Anthropic's Claude product overview page, labeled "Opus High," show Claude asking a clarifying question before acting on an ambiguous request. Told to roll the H2 budget with the new headcount plan, Claude finds two plans, notes that v3 is newer while v2 still carries the contractor lines, and asks, "Which is the plan of record?"

In a call-preparation demo, Claude finds three accounts named Meridian in the CRM and points to the one on that day's calendar. Asked for a QBR for Northfield, it asks which quarter is meant and whether the audience is "their exec team or ours." Work begins after the user's short reply.